An employment lawyer asks Claude how California courts have treated non-compete agreements for executives since 2020. She wants to know that the work has begun and that her question was understood, and she has no use for tracking codes.

The `cocounsel-legal:deep-research` skill covers this moment. It runs Westlaw Deep Research and ships in the CoCounsel Legal plugin in the anthropics/claude-for-legal repository. Starting research returns a `conversation_id`, which Claude saves for later calls. The skill then tells Claude to inform the user that deep research is underway and to restate the legal question briefly in natural, professional language. It also says not to show the `conversation_id` to the user. This follows the skill's communication rules, which have Claude speak about the research itself and leave out the mechanics of tracking it. The lawyer should see her question restated and no identifier.